Overrides supplied through `agent_with_overrides`, when a Claude Managed Agents session (beta) is created, reach two kinds of agent in a multiagent session: the coordinator, which delegates the work, and the copies it spawns through the `{type: "self"}` roster entry. They go no further. A roster agent referenced by ID, whether as a bare string or as `{type: "agent", id, version?}`, always runs with its own as-created configuration.